**Pixel indexing in YUV420 (I420)**

YUV420 (I420) pixel indexing uses two different formulas, because the planes have different resolutions. For the pixel at (x, y), the brightness value Y sits at `yBuffer[y * width + x]` in the full-resolution plane. The color values U and V are subsampled 2x2, so both are read at index `(y/2) * (width/2) + (x/2)`. In the Zoom Windows Meeting SDK, the buffers come from a frame's `GetYBuffer()`, `GetUBuffer()` and `GetVBuffer()` methods.

```cpp
int x = 100, y = 50;
unsigned char yValue = yBuffer[y * width + x];
unsigned char uValue = uBuffer[(y/2) * (width/2) + (x/2)];
unsigned char vValue = vBuffer[(y/2) * (width/2) + (x/2)];
```